**Session resume speed in Claude Code 2.1.281**

Session resume, the act of picking up an earlier Claude Code session, got two speed improvements in version 2.1.281 on September 23, 2026. Long sessions that had read many files resumed faster, and the restored file cache now matched the files as they were read. Very long sessions that had been compacted also took less time to resume. That second gain was most noticeable through the Agent SDK and Claude Desktop.